**`computer_toolset_20260801` as the upgrade target for both earlier versions**

`computer_toolset_20260801` is the current form of Claude's computer use tool, which gives Claude screenshot, mouse and keyboard control of a desktop. It succeeds two beta versions, `computer_20251124` and `computer_20250124`, and both reach it through one shared list of ten changes that are applied together. The upgrade has a specific trigger: adopting a model that accepts the toolset but refuses the version in use, Claude Opus 5.6 being one example. An integration that stays on a model listed for its version runs as before, with nothing to edit.